**Field guide: the names you meet in a Resumable Messages exchange**

Resumable Messages, a beta feature of the Claude API, continue one long assistant turn across several requests. These are the fields involved, in the order in which they matter.

**`anthropic-beta: resumption-2026-10-08`** is the header that a request sends to use the feature.

**`resumption`** is the request parameter. The opening request gives it the type `enabled`, written `"resumption": {"type": "enabled"}`, with no token. A resuming request puts the token here.

**Pause conditions.** The API can pause a turn and issue a resumption token in three cases: the response hits `max_tokens`, it runs into the server timeout, or it stops with `pause_turn`.

**`content`** in a paused response holds only the blocks that finished, for example a complete `thinking` block.

**`incomplete_content`** holds the output that was cut off, such as an `incomplete_text` item. Your application leaves these items out of the next request, since the API replays incomplete blocks by itself on resumption.

**`stop_details.resumption`** has the type `available` and contains the token. The token stands in for the incomplete block.

**The resuming request** repeats the original request, adds the complete blocks as an assistant message, and supplies the token in `resumption`.

**The resumed block** arrives whole. A text block that was interrupted comes back with the text from before the pause and the new text together.

**`stop_reason`** tells you where the turn stands. A value of `max_tokens` together with an available token marks a pause, and `end_turn` marks a finished turn. The finished assistant turn is made of the complete blocks gathered from every response.